Three URLs come into use when a Model Context Protocol (MCP) server's Protected Resource Metadata (PRM) names an authorization server with a path, for example `https://auth.example.com/oauth/tenant42`. First is `https://auth.example.com/.well-known/oauth-authorization-server/oauth/tenant42`. Second is `https://auth.example.com/.well-known/openid-configuration/oauth/tenant42`. Third is `https://auth.example.com/oauth/tenant42/.well-known/openid-configuration`, the only one that places the well-known segment after the path. Anthropic's draft announcement in the anthropics/claude-ai-mcp GitHub repository lists this order as Claude.ai's path-aware discovery using the PRM-provided URL.